Marco, a designer who occasionally files bugs, types "@claude!" at the end of an excited comment on an issue. Nothing happens. A colleague tries "@claude-bot" and also gets silence, though both have write access to the repository.

Claude Code Action, the GitHub action that responds to mentions on pull requests and issues, matches its trigger using word boundaries. That means `@claude` must be a complete word. Variations such as `@claude-bot`, `@claude!` or `claude@mention` won't work unless the `trigger_phrase` is customized.

The quick fix is for Marco to post the comment again with `@claude` standing alone, followed by a space and his request. If the team would prefer a different wording to summon Claude, whoever maintains the workflow can customize `trigger_phrase` for the action.